**`memory_toolset_20261030`**

`memory_toolset_20261030` is the memory toolset in Claude Managed Agents on Amazon Bedrock (beta). You add it to the agent's tools so the agent can use memory, because a memory store isn't mounted as a directory on this platform. When you set no permission policy in the toolset's `default_config`, it gets `always_allow`. Under that default its calls run without your approval, which covers both writing memories and deleting them.